### Submit, poll, download: how many actions?

*Batch pipeline on Claude Platform on AWS makes three calls: create the batch, check it by ID, fetch results. Three IAM actions?*

Two. Creating the message batch with `POST /v1/messages/batches` needs `CreateBatchInference`. The other two calls share `GetBatchInference`, which authorizes `GET /v1/messages/batches/{id}` for the batch metadata and `GET /v1/messages/batches/{id}/results` for the output.

```text
aws-external-anthropic:CreateBatchInference
aws-external-anthropic:GetBatchInference
```

That sharing affects other principals too. Any policy with a `Get*` wildcard lets its holder download batch results, not merely view metadata. The managed policies `AnthropicReadOnlyAccess`, `AnthropicInferenceAccess` and `AnthropicLimitedAccess` all include `GetBatchInference` through their `Get*` wildcards.